Suppose an agent in Claude Managed Agents has pushed a branch from a mounted repository and now has to open a pull request. The mounted repository gives filesystem and git access only, so the agent also needs the GitHub MCP server and its `create_pull_request` tool. In the Python SDK, two arguments of `client.beta.agents.create` provide that, linked by the shared string `"github"`:

```python
mcp_servers=[{"type": "url", "name": "github", "url": "https://api.githubcopilot.com/mcp/"}],
tools=[{"type": "mcp_toolset", "mcp_server_name": "github"}],
```

The server declaration is `mcp_servers`, and the matching tool entry has the type `mcp_toolset`. Authentication for the server comes from a vault attached to the session.